Building pitches, researching markets, running KYC (know your customer) screening, reconciling the general ledger, and closing the books at month end are finance tasks for which Anthropic offers pre-built agent templates. The pitch builder, market researcher, KYC screener, general ledger reconciler, and month-end closer are part of a set of 10 templates covered in Anthropic's deployment guide for financial services, introduced on May 5, 2026.